**One known link, one open question**

A birdwatching app's agent handles two kinds of request. Sometimes a user pastes the address of a sightings page and asks for a summary. Other times the user asks which wetlands nearby have reported a rare heron, with no link at all.

The built-in toolset of Claude Managed Agents (beta) has a tool for each case. `web_fetch` retrieves content from a URL, which suits the pasted link. `web_search` searches the web for information, which suits the open question. Both are on by default when the agent includes `agent_toolset_20260401`.

Platform matters here. Amazon Bedrock offers neither `web_fetch` nor `web_search`. An agent running there can still search, using AWS's Web Search Tool through Amazon Bedrock AgentCore Gateway.